**Why new decks get a theme, layouts, placeholders and sections**

Someone who receives a generated presentation may want to change its look from a single place, or open it in PowerPoint and edit it without a struggle. Anthropic's pptx skill (`skills/pptx/SKILL.md` in `anthropics/skills`) says both become possible when the file rests on a theme, layouts, placeholders and sections. That construction is therefore the default for anything Claude creates with `pptxgenjs` under the skill, set aside only if the user requests a quick throwaway. The skill's name for such a file is a structured deck.